**No settings file after installing Claude Code**

Finding no settings file right after you install Claude Code is normal, because the install doesn't make one. A repository you clone might bring its own, since a team already using Claude Code may have committed `.claude/settings.json`, the shared project settings file. A project without one needs you to add it in the project folder. Settings that your organization delivers, called managed settings, are different: creating and editing them isn't your job.